**Who kicks off linking a cloud account to Anthropic, and where do they click?**

It takes an admin or owner of the organization that creates your Claude Platform user profiles. That person opens Anthropic's Verification Portal at `portal.anthropic.com`, goes to **Linked accounts**, and begins linking the AWS account or Google Cloud project.

The entry point differs when that organization is on Claude Platform on AWS. There, the person signs in to the Claude Console from AWS using the **Admin** role, goes to the Grants or Programs page, and clicks **Open Verification Portal**.

For an AWS account that needs Enterprise Frontier Safeguards or zero data retention, start from AWS and ask your Anthropic account team how.